**Everything a worker touches beyond the queue**

An architecture firm runs an agent's tools in its own sandbox to check building drawings. The developer planning access for that process noted only the permission for picking up jobs, then realized that the process also has to read the conversation and send results back.

This process is a self-hosted sandbox worker. On Claude Models on Google Cloud (Anthropic managed), `environments.processWork` covers its queue actions, such as polling and heartbeats, but running a session takes further Google Cloud IAM permissions. For example, the worker needs `sessions.get` to read the session and its events, `sessions.update` to send tool results, and `skills.get` to download the agent's skills. Each route is checked individually, and a missing permission produces an HTTP 403 error.

Those three are examples and not a complete list. The predefined roles `roles/claude.user` and `roles/claude.admin` include every permission that a worker needs.